An unfamiliar certificate authority (CA) on a Claude Enterprise MCP tunnel's page might be an old one still served by an install, and that possibility gets checked first. The check opens the procedure named "Revoke an unused certificate", which you work through with an Owner. Revocation alone doesn't settle a CA that still has no explanation: such a case also requires the steps for responding to a compromised MCP tunnel.